Darnell's status widget appears in the chat when his tool runs, but it shows "Loading..." until someone clicks a refresh button. He wants the first answer to fill in by itself.

The widget is an MCP App, an interactive UI that a Model Context Protocol host renders alongside a tool call. The `App` class offers `app.ontoolresult`, a callback that fires when the host pushes a tool result to the app, for example when the tool is first called and the UI renders. A typical TypeScript handler finds the text content and displays it:

```typescript
import { App } from "@modelcontextprotocol/ext-apps";

const serverTimeEl = document.getElementById("server-time")!;
const app = new App({ name: "Get Time App", version: "1.0.0" });
app.connect();

app.ontoolresult = (result) => {
  const time = result.content?.find((c) => c.type === "text")?.text;
  serverTimeEl.textContent = time ?? "[ERROR]";
};
```

If the result holds no text item, this handler shows `[ERROR]` in place of a value.